`workspace_id` is an optional argument of the `provider "anthropic"` block on the Claude API, and a block that uses an organization-level credential, such as an `org:admin` login, can't set it. One exception exists in this beta Terraform provider (`anthropics/anthropic`). From provider version 0.2.0, an API key that isn't scoped to a workspace acts in the workspace that `workspace_id` names. An Admin API key does not qualify for the exception.